A bookstore chain generates shelf blurbs with Claude in bulk. Its script resends every failed item the next night. Some go through on the second try, while the same forty fail again and again.

The two groups need different handling, and Claude's Message Batches API gives the information to separate them. For a result of type `errored`, the API error is at `result.result.error.error`. When its `type` is `invalid_request_error`, the request has a validation error and must be fixed before retrying. Other types are treated as server errors, which are safe to retry. Inside the TypeScript SDK results loop:

```typescript
if (result.result.type === "errored") {
  const apiError = result.result.error.error;
  if (apiError.type === "invalid_request_error") {
    console.log(`[${result.custom_id}] Validation error - fix and retry`);
  } else {
    console.log(`[${result.custom_id}] Server error - safe to retry`);
  }
}
```

The script can then set validation errors aside for a developer and resend the others.